Marisa runs engineering at a small tutoring company and has been asked to add live video lessons to the product. Zoom offers several ways to do it, and she doesn't want to read its whole documentation tree before knowing which one applies.

The Zoom plugin addresses this problem. It is a Claude plugin for planning, building and debugging Zoom integrations, located at `partner-built/zoom-plugin` in Anthropic's GitHub repository `anthropics/knowledge-work-plugins`. According to its README, the plugin helps with four jobs: choosing the right Zoom surface (the Zoom product or interface to build on), shaping the implementation, debugging failures, and routing into the right Zoom references. It does this without making the user read the whole doc tree first, so Marisa can begin from her goal rather than from Zoom's documentation.